Priya builds a scheduling assistant for a dental clinic on Claude through Google Cloud's Vertex AI. She gave Claude two tools, functions on her server that Claude can ask to have run. Her code sends the patient's question, runs one tool, sends back the result and prints whatever arrives next. Some questions end with no answer at all, because the second response is another tool request.

What she needs is multi-turn tool use. When an application offers multiple tools, Claude may need to call several of them in sequence for a single question, making multiple tool requests before giving a final answer. "What day is 103 days from today?" needs the current date first and the date arithmetic second. Her application has to handle this automatically: after each tool result, it checks whether Claude is asking for another tool, runs it if so, and stops only when no tool is requested.